Access Transparency has two limits to know before relying on it. It records, through the Compliance API, access to your data by Anthropic personnel, but only for the data that it covers. On Claude Platform (the Claude API, set up in the Claude Console), it has no record for data in customer-owned storage, the bucket that Enterprise Frontier Safeguards (EFS, in beta) requires. Its events are also delayed: each one reaches your Activity Feed within 2 business days of the access.